**Switching the design of the Claude Code chat panel**

The chat panel and sessions list of the Claude Code VS Code extension come in two designs, and which one you start with depends on your install. From extension v2.1.333 you can pick the design yourself. After toggling the option, run **Developer: Reload Window** from the Command Palette in each open window, because the new design appears only after a reload. The option is labeled **New Look**, and its full name is `claudeCode.newLook`.